# How to mark up a DPA the way the dpa-review skill prescribes

The dpa-review skill in the privacy-legal plugin of Anthropic's claude-for-legal repository tells Claude to edit a Data Processing Agreement (DPA) at the smallest possible granularity. It treats a redline, the marked-up set of changes returned to the counterparty, as a negotiation artifact and not a rewrite. By its reasoning, replacing clauses wholesale is aggressive, makes the other side re-read the entire clause and throws away drafting that was fine. Surgical edits signal specific asks and are quicker to read, understand and accept.

Choose the smallest edit that reaches the team's playbook position:

1. Change a word before a phrase, as in "twelve (12)" → "twenty-four (24)".
2. Change a phrase before a sentence, as in "paid by the Buyer" → "paid and payable by the Buyer".
3. Restructure a subclause before replacing the sentence, for instance by adding "(a)" and "(b)" to split a compound condition.
4. Replace a sentence before replacing the clause.
5. Replace a whole clause only when the counterparty's text is so far from the team's position that surgical edits would be harder to read than a fresh draft, and say so in the transmittal.

For some clauses the skill already names the change. If the company is the processor and the customer may issue binding "instructions", which the skill regards as open-ended operational control, the term is to be defined as "documented in the Agreement or agreed in writing". If the company is the controller and the vendor may use data for "service improvement", the skill sees potential training on that data. It tells Claude to strike the clause and limit processing to providing the service to the controller.